**`metrics.md` in an eval hill-climb**

`metrics.md` carries a per-variant comparison table for aggregate metrics in the `/claude-api hillclimb` workflow, the loop that tunes a Claude-powered app against a fixed eval. An aggregate metric is computed across cases instead of per row. Inter-rep consistency, meaning agreement among repeated runs, is one example. The table puts the comparison itself on the record, where a prose description alone would fall short. The full report viewer, built by `build-report.mjs`, renders this table.